**Q: When I build a patent claim chart with the `/claim-chart` skill in Anthropic's litigation-legal plugin, which claim terms get flagged as likely to be fought over?**

A: Step 2 of the patent workflow, the claim construction check, tells Claude to flag five kinds of disputed terms. The first is coined terms or terms that the patent's specification defines. The second is terms with prosecution history, meaning amendments, arguments or disavowals. Third comes functional language such as "configured to", "adapted to" or "operable to". Fourth are relative terms like "substantially" and "about". The fifth is computer-implemented terms. The skill lives in the GitHub repository anthropics/claude-for-legal, and like every output of the plugin, the chart is a draft for attorney review rather than a legal conclusion.